**Webhook deduplication in the Vercel self-hosted sandbox quickstart**

Webhook deduplication in the Vercel self-hosted sandbox quickstart (anthropics/claude-quickstarts) is keyed on the event ID and held in the function instance's memory. The function tracks "handled" events and "in flight" events separately. The mechanism is best effort, because Vercel may serve a retried delivery from another instance, which has its own memory. Nothing depends on it, though: claiming a work item from the self-hosted environment's queue is atomic on the server.